Facing a blank page, a neurologist wants a starting checklist of the kinds of requirements volunteers for her migraine trial might need to meet, so that she overlooks nothing obvious.

Section 5.1 of the NIH/FDA protocol template, packaged with the clinical-trial-protocol skill in Anthropic's anthropics/healthcare repository, offers one. It suggests considering these inclusion criteria: provision of appropriate consent and assent, willingness and ability to participate in study procedures, age range, health status, specific clinical diagnosis or symptoms, background medical treatment, laboratory ranges, and use of appropriate contraception. The template presents them as "some criteria to consider" and says additional criteria should be included as appropriate for the study design and risk. The neurologist goes through the eight items, decides which apply, and adds criteria specific to her trial's design and risks.